**Archived workspace: can I still read a service account's membership in it? I'd expect either the old record or a 404.**

You get neither. When the workspace is archived, the Claude API's Get Service Account Workspace Member endpoint (beta organization API) responds with a 400 error. That applies to this request:

```
GET /v1/organizations/workspaces/{workspace_id}/service_accounts/{service_account_id}
```

The status differs depending on what was archived. A `workspace_id` that points to an archived workspace produces 400, while a `service_account_id` that points to an archived service account produces 404. If a script loops over workspaces to read each `workspace_role`, it should expect a 400 on the archived ones. The endpoint requires an OAuth access token with the `org:admin` scope and does not accept Admin API keys.